Following a runbook for per-agent OAuth tokens, an operator at a translation service lists agents through the API, opens the server log and finds no trace of the call. He can't tell whether that is a pass or a failure.

It is neither yet. This check tells whether the standard setup for workload authorization grants (beta) fits a self-hosted Claude Managed Agents server. The evidence is that call's `/v1/agents` `request` line in a server's `info`-level log:

| What the log shows | What to do |
|---|---|
| Status `200`, no `workspace` field | Continue |
| Line missing, or another status | Fix the call or the log level, then try again |
| A `workspace` field | Stop |

With a `workspace` field, the steps can open other hosts. The rules for `config.mcp.allowed_hostnames` in the release archive's documentation cover that case.